build-segment, included in the Beehiiv plugin on the Claude marketplace, takes a plain-language description of an audience and turns it into a beehiiv subscriber segment, meaning a group of subscribers who fit that description. It also reports how many readers the segment matches. The listing says to use it when someone wants to find, group, target or count subscribers.